**Q: I already turned off idle cleanup for our Docker Compose restore of self-hosted Claude Managed Agents. That's handled now, right?**

Not entirely, because your terminal can undo it. A value of `CMA_SANDBOX_WORKSPACE_KEEP` set in the terminal can turn idle cleanup back on. Clear the variable before you bring the stack down:

```bash
unset CMA_SANDBOX_WORKSPACE_KEEP
docker compose down
```

Run the `unset` in the terminal that you use for every `docker compose` command in the restore. Run `docker compose down` in the Compose directory where you last started the stack, which is the old release's directory after a failed redeploy. Turning off idle cleanup is a prerequisite of the restore.